Claude Code is shown eliminating N+1 database queries, the problem of making database calls inside loops, in Anthropic's article "Optimize code performance quickly" (October 6, 2025). In the example it scans the codebase for loops that trigger queries, identifies the ORM (object-relational mapping) patterns causing N+1 problems, and implements eager loading or batch query solutions. It then measures query reduction and response time improvements and generates tests preventing N+1 regressions. The article says Claude Code typically identifies additional optimizations, such as composite indexes on frequently queried columns or Redis caching for repeated queries.